**A created session is not a provisioned sandbox (Claude Managed Agents)**

Runtime code should not treat a freshly created session as evidence that a sandbox has been provisioned. In Claude Managed Agents the sandbox is the per-session container where tools like `bash` and `write` run. The creation step, `sessions.create()`, is narrower than it may appear: it resolves resources such as mounted files and repositories, while provisioning of the container is not part of that step.